**Your Claude account stores your customizations**

Connectors, skills, and plugins that you add in claude.ai or the Claude desktop app are saved to your Claude account. As a result, you have them in chat on the web, on desktop, and on mobile, wherever you sign in. Claude Code picks them up as well, provided you sign in to Claude Code with the same account.